**I'm pretty new to this. We sent a lot more traffic to the Claude API all at once and started seeing 429s with `ramp_limit_exceeded`. What are we supposed to do now?**

That code means you hit a ramp limit, the Claude API's cap on how fast your organization's token usage on a model can grow. It can follow a sharp jump in traffic even when you are under your rate limits. Anthropic's advice has three steps, in order. First, wait the number of seconds given in `retry-after`. Next, keep your traffic steady at the level where requests succeed. After that, raise traffic gradually. On the Messages API, `ramp_limit_exceeded` appears in `error.details.error_code` of the 429 `rate_limit_error`.